**Q: Our call was really about one question, and we settled it. Full meeting notes feel like the wrong format. Is Claude Tag limited to notes?**

No. Claude Tag writes whichever kind of document you name, working from the same thread. When a call resolved a single question, reply in the transcript's thread and ask Claude for a decision doc in place of meeting notes.

So even if your channel's standing responsibility (the instruction sent once that covers each new transcript) has Claude post decisions and action items, you can request a different document for a particular call by naming it in that call's thread.